Whether a C# program already holds a model ID decides which Claude call it makes. With an ID in hand, one awaited lookup returns that model. Without one, the program requests a page of models and walks through the results using `await foreach`, reading `ID` from each. In the Anthropic C# SDK these are `Retrieve`, and `List()` followed by `Paginate()`, both on `client.Models`, the Models API.

```csharp
var known = await client.Models.Retrieve("claude-opus-5-6");

var page = await client.Models.List();
await foreach (var m in page.Paginate())
{
    Console.WriteLine(m.ID);
}
```